Remote session endpoints are the Compliance API family for sessions that run in the cloud, in Anthropic-managed environments. They live at `/v1/compliance/apps/sessions/remote`, are read-only, and are open only to Claude Enterprise organizations. Their session list accepts a filter for specific users, which takes user IDs from the List organization users endpoint. Listing sessions for the whole organization needs no such IDs. Not every cloud session counts as remote: the family covers only Cowork, Claude Tag, Claude Duet and the new projects experience.